Dmitri maintains a team's Claude Code setup and is deciding which requests should lead to a hands-on visual tool and which can stay as ordinary text. One analyst recently asked for "something I can click around in" to explore a tangle of pipeline options.

The README of the Playground plugin gives the rule. It says to use the plugin when a user asks for an interactive playground, explorer, or visual tool for a topic. A playground here is a single HTML file with controls, a live preview and a copyable prompt. The README singles out one kind of case especially: an input space that is large, visual, or structural and hard to express as plain text. The analyst's request matches on both counts, since it asks for an explorer and the pipeline options are many and structural.